**Q: We have Zoom raw data capture working on Linux and now need Windows. I expect a completely different API to learn. True?**

No, Windows uses the same raw data API as Linux, according to the Raw Recording guide in the Zoom plugin, a partner-built plugin in Anthropic's knowledge-work-plugins repository. You subscribe after joining the meeting. The Windows example also sets the video resolution, calling `setRawDataResolution(ZoomSDKResolution_720P)` on the helper from `GetRawdataRendererHelper()` before it subscribes to `RAW_DATA_TYPE_VIDEO`. `AudioRawDataDelegate` and `VideoRawDataDelegate` are the callback classes that receive the audio and the frames:

```cpp
auto* pRawDataHelper = GetAudioRawdataHelper();
pRawDataHelper->subscribe(new AudioRawDataDelegate());

auto* pVideoHelper = GetRawdataRendererHelper();
pVideoHelper->setRawDataResolution(ZoomSDKResolution_720P);
pVideoHelper->subscribe(userId, RAW_DATA_TYPE_VIDEO, new VideoRawDataDelegate());
```